# Annotated code: one Python function for Plugins API failures

This Python function chooses an action for a failed call to the Plugins API (Claude Enterprise organizations only). The caller supplies the status, the headers, the parsed JSON body, and whether the request is safe to repeat.

```python
def next_action(status, headers, body, safe_to_repeat, attempt, max_attempts):
    details = body.get("error", {}).get("details", {})
    if details.get("error_code") == "plugin_name_taken":
        return ("inspect_plugin", details.get("plugin_id"))
    if status == 429:
        return ("wait_then_retry", int(headers["retry-after"]))
    if status == 503 and safe_to_repeat and attempt < max_attempts:
        return ("backoff_then_retry", attempt)
    return ("report", body.get("request_id"))
```

**The `details` lookup.** Errors use the standard Claude API shape. `error.details.error_code` appears when one status has several causes needing different handling, joined by `plugin_id` or `plugin_version_id` when the cause involves one. These fields can be absent, so the code uses `.get`.

**No exhaustive match.** Error codes can gain values at any time, as can component types, `reach`, scan fields, and marketplace `source`. An unfamiliar code falls through to the status checks and raises nothing.

**One branch for `429`.** The cause may be a rate limit, a brief lack of capacity for another upload, served-version change, or validation, or an upload from an organization over its content-scan rate. All of them call for waiting `retry-after` seconds and retrying.

**The guarded `503` branch.** This status usually marks a temporary failure. The retry uses backoff, stops at a limit that the caller sets through `max_attempts`, and runs only for requests that are safe to repeat. Uploads pass `False`.

**The fallback.** `request_id` is the value to quote when contacting support.